**Teams here spin up new GitHub repos all the time. Can Claude pick them up in Slack without me updating the Bundle for each one?**

An `owner/*` entry does that. In a Claude Tag Bundle's repository list, an entry such as `acme-labs/*` covers every repository that Claude's GitHub App reaches in that GitHub organization, including ones it reaches later.

Coverage follows the App's reach, which its installation determines, so a new repository is covered once the App reaches it. Consider which list holds the entry: in `repositories`, the write access list, it lets Claude write to those future repositories too. You can set the entry through the Claude Tag API, a beta available to Claude Enterprise organizations only.